**Q: My Claude API app builds meal plans for athletes. The prompt opens with "What should this person eat?" How would you fix it?**

Replace the question with an instruction. Anthropic's "Building with the Claude API" course works through this same case, treating "What should this person eat?" as a weak prompt and rewriting it as:

```
Generate a one-day meal plan for an athlete that meets their dietary restrictions.
```

The rewrite applies the course's two principles for a prompt's first line. It is clear, meaning it states Claude's task exactly and in simple language. It is also direct, meaning it is an instruction that begins with an action verb, "Generate," instead of a question.